The approver line in the counter-notice gate of the takedown skill, part of Anthropic's claude-for-legal ip-legal plugin, is filled from the user's practice profile, the configuration written by the plugin's cold-start interview. The name comes from Enforcement posture → Approval matrix. The gate notes that counter-notices generally route above the approver for an ordinary DMCA takedown, because a counter-notice includes a federal-jurisdiction admission.